**How to Define an AWS Bucket with `anthropic_beta_external_storage`**

This how-to uses the Anthropic Terraform provider (public beta) to register an AWS bucket as External Storage, a bucket in your own cloud account that receives inference data from Anthropic.

**Step 1. Prepare the bucket.** Set up the bucket and Anthropic's access to it before running Terraform. Creating the resource activates the storage, and Anthropic checks the bucket during activation.

**Step 2. Decide on a user profile.** The optional `user_profile_id` argument binds the storage to a user profile. Bound storage can be attached only to Workspaces with that profile, and the bucket's setup must name the same ID. The binding can't be changed later, and editing the argument destroys and re-creates the resource.

**Step 3. Write the configuration.** These are the documentation's sample values:

```terraform
resource "anthropic_beta_external_storage" "example_beta_external_storage" {
  provider_config = {
    aws = {
      account_id  = "111122223333"
      bucket_name = "acme-safety-retention"
      region      = "us-east-1"
    }
  }
}
```

Here `account_id` is the 12-digit ID of the AWS account that owns the bucket. The `bucket_name` omits `s3://` and has 3 to 63 lower-case letters, digits and hyphens, with a letter or digit at each end. The `region` is the bucket's AWS region, and activation fails if Anthropic can't use buckets there.

**Step 4. Apply.** A failed check stops the apply and the failed checks are shown. The apply after that replaces the storage.

**Step 5. Attach the storage.** To put it to use, attach it to a workspace with `inference_data_privacy` on the `anthropic_beta_workspace` resource.